# Help desk questions about /resume in Claude Desktop SSH sessions

These questions come from users whose Claude Desktop app connects over SSH to a remote host, where `/resume` lists saved Claude Code sessions.

**My device doesn't send requests straight to Amazon Bedrock. Can I still resume?**
Yes, though `/resume` will be missing from the slash menu. Open a terminal on the host and run `claude --resume`.

**My host runs Windows and I see `Sessions on this host can't be listed.`**
That message says the device or the host doesn't qualify, and a Windows host is one reason. When Windows isn't involved, your administrator checks the log.

**What does `Couldn't load sessions from the host.` mean?**
The host gave no usable answer, or the connection is down. Select **Try again**. If the same text returns, tell your administrator, who will read the log and check that any launcher responds correctly and in time.

**Our script ran `claude -p` last night. Why isn't that session listed?**
A program started it, which is a known reason for a session to be missing.

**I used a session in the app, and now `/resume` doesn't show it.**
Look in the sidebar and among your archived sessions. Claude Desktop may already have that session for this host, which is a cause for its absence from the list.

**I see `Only recent sessions that ran on Amazon Bedrock are listed.` and my long session is gone.**
Several things can cause this. The session's file may exceed 64 MiB, take too long to check, or include another provider's reply, or many newer session files may fill the folder. Resume it from a terminal on the host.